**Why toggling speed mid-conversation costs extra**

Flipping `/fast` repeatedly during a long Claude Code conversation adds charges, since part or all of the conversation gets billed again on each switch after the first. The initial switch has its own cost: the existing history is charged as a cache write at the higher fast mode rate, an amount that is lowest when the conversation has just begun. The reason behind both charges is that standard speed and fast mode, the high-speed configuration, do not share a cache.